**Picking up skills stored in another directory**

Skills kept in an additional directory started loading automatically in Claude Code on February 5, 2026, with the 2.1.32 release. Two things had to be true for this to happen. The skills had to be defined in that directory's `.claude/skills/` folder, and the directory had to be given to Claude Code through the `--add-dir` flag.